# Worked example: cache lookback across three conversation turns

An application calls the Claude Messages API with prompt caching. It appends content blocks each turn and sets `cache_control` on the final block of every request, making that block the cache breakpoint. When no entry matches at a breakpoint, the system looks backward for an entry written by an earlier request. It checks at most 20 positions per breakpoint, and the breakpoint counts as position one.

| Turn | Blocks | Breakpoint | Result |
| --- | --- | --- | --- |
| 1 | 10 | Block 10 | Nothing is cached yet, so an entry is written at block 10. |
| 2 | 15 | Block 15 | The cache hits at block 10, and a new entry is written at block 15. |
| 3 | 35 | Block 35 | No cache hit occurs. |

In turn 2, block 15 has no entry, so the system walks back until it reaches the turn-1 entry at block 10. Only blocks 11 through 15 are processed fresh. Marking the final block works this way whenever a turn adds fewer than 20 blocks, since the earlier content never changes.

Turn 3 adds exactly 20 blocks. The 20 positions checked run from block 35 down to block 16, and none of them has an entry. The turn-2 entry at block 15 lies one position beyond the window.

A second breakpoint on block 15 repairs turn 3. It opens its own lookback window starting at block 15, which finds the turn-2 entry.

That repair succeeds only because turn 2 had written at block 15. The lookback finds nothing where no earlier request wrote. A conversation that may jump 20 or more blocks past its last write should carry the second breakpoint closer to that position from the start, so that a write is there before it's needed.